Accepting a settlement resolves claims, typically requires a release, and can reach into insurance, tax and related matters. Because of those legal consequences, a user whose role is Non-lawyer is asked "Have you reviewed this with an attorney?" before the acceptance is logged. Claude learns the role from the `## Who's using this` section of the plugin's `CLAUDE.md`. This step belongs to the settlement-acceptance gate of `matter-update`, a skill in the litigation-legal plugin of anthropics/claude-for-legal.